`VERBOSITY` and `MAX_TURNS` are settings in a breakout's `config.py` in Anthropic's Python Agent SDK workshop (`anthropics/agent-sdk-workshop`). `VERBOSITY` controls whether tool calls are displayed: the default, `"verbose"`, shows them, and `"normal"` hides them. `MAX_TURNS` is a safety cap on the agentic loop, with a default of `30`. Written out, the defaults look like this:

```python
VERBOSITY = "verbose"
MAX_TURNS = 30
```